**Seeing which settings Claude Desktop read**

A remote employee's Claude Desktop won't connect to Claude for Government. The administrator helping her has been comparing screenshots against his profile, guessing at a typo.

A diagnostic report replaces the guessing. She opens **Help**, chooses **Troubleshooting**, then **Generate Diagnostic Report**, and clicks **Export to file**. The app saves a `.zip` file.

Inside it, the administrator opens `managed-config.txt`. That file shows where the configuration was read from and each key's configured or default value, so he can compare a key such as `bootstrapUrl` (the address of Claude for Government) with what he deployed. Anything the app could not parse is listed under `Parse errors`. Secret values are redacted.

A missing file is a result too: if the report contains no `managed-config.txt`, no configuration reached the app.